A Model Context Protocol proposal (SEP) shows its status in two places: the `Status` line of its markdown file and a label on its pull request. The file is the canonical one, because it is versioned together with the proposal. The sponsor, meaning the maintainer championing the SEP, must apply a matching label (`draft`, `in-review`, `accepted`, `final` and so on) and keep both aligned. This arrangement is specified in SEP-1850, the PR-Based SEP Workflow created 2025-11-20, whose Final text does not reflect later protocol changes.